Zero data retention and HIPAA readiness each narrow which local sessions (sessions on users' machines) Anthropic's Compliance API includes. A local session for which zero data retention is in effect is not included. In an organization that has HIPAA readiness enabled, the limit depends on the product: local sessions from any product other than Cowork and Claude Code are left out.